Lucía manages a block of rental flats. When a tenant reports a leak, she wants to pass an agent her written note, a photo of the ceiling and the lease, and her developer needs to know which kinds of content a message can carry.

In the beta Managed Agents API on Amazon Bedrock, a user message is built from content blocks, typed as `BetaManagedAgentsBedrockUserContentBlock`. A block can be `text`, `image` or `document`:

```
BetaManagedAgentsBedrockUserContentBlock = BetaManagedAgentsTextBlock or BetaManagedAgentsBedrockImageBlock or BetaManagedAgentsBedrockDocumentBlock
```

Lucía's note fits a `text` block (`BetaManagedAgentsTextBlock`), the photo an `image` block (`BetaManagedAgentsBedrockImageBlock`), and the lease a `document` block (`BetaManagedAgentsBedrockDocumentBlock`). The image and document types carry "Bedrock" in their names, while the text type does not. Those three are the only variants of the union.